Under SEP-2484, a Model Context Protocol (MCP) proposal created 2026-03-27, the sponsor of an in-scope Standards Track SEP is responsible for ensuring that a conformance scenario gets written. Scenarios are authored in TypeScript, and contributors new to the conformance repository should begin with its CONTRIBUTING guide. In practice the SEP author is often best positioned for the work, because writing the test exposes ambiguities in the normative language that cost less to fix before `Final` than after.